**The baseline spans train and test**

The baseline in eval hill-climbing is a run of the unmodified Claude-powered app over the full eval set, not over a single split. It uses the rep count that the user chose, meaning the number of times each prompt is repeated. The result is recorded in two places, the `baseline/` directory and `_state.json`.